**Q: My understanding is that an Agent SDK agent isn't finished once it acts, and that checking the result is part of the cycle. Correct?**

Yes. The agent loop that Anthropic describes in "Building agents with the Claude Agent SDK" (September 29, 2025) runs gather context, take action, verify work, then repeat. The Claude Agent SDK finishes that loop by evaluating its work.

Anthropic's argument is that agents able to check and improve their own output are "fundamentally more reliable." The article gives three reasons: such agents catch mistakes before they compound, they self-correct when they drift, and they get better as they iterate.